**My helper function always passes a list of starting events, which is sometimes empty. Should I strip the field in that case?**

You can leave it in. For a Claude Managed Agents session create call, an empty `initial_events` list is equivalent to omitting the field. Either way the session is registered in `idle` and no work starts. Its sandbox is provisioned later, when the session first needs it.

Do make sure the helper's callers handle both results. An empty list yields an `idle` session that is waiting for input such as a `user.message`, while a list with at least one event yields a session created directly in `running`. The `status` on the create response tells you which one you got.